Two cells, meaning two pairings of model tier and effort level, were enough to locate the winning configuration when one measured Claude migration on an ordinary-workload eval was replayed. First a high new-generation tier cleared the quality floor at low effort. Then the next tier down cleared it at low effort too, provided the prompt had been cleaned. The procedure that produces this short path, lowering the tier after a pass and raising effort after a fail, is called the model × effort cost walk.